**Choosing a format for an announcement with the draft-content skill**

The draft-content skill in the marketing plugin of Anthropic's anthropics/knowledge-work-plugins repository drafts blog posts, social media posts, email newsletters, landing pages, press releases and case studies, adding channel-specific formatting and SEO recommendations. Its intended uses include producing headline or subject line options and adapting a message to a particular platform, audience and brand voice. Three of its formats are set out here by what each draft should contain.

**If the announcement needs a dateline, ask for a press release.** The skill tells Claude to write a headline in press release convention, a dateline and location, and a lead paragraph answering who, what, when, where and why, all in standard press release formatting. Quotes arrive as placeholder guidance, and the company boilerplate and media contact are placeholders, so those parts remain for you to complete.

**If you want subject lines to compare, ask for an email newsletter.** This format calls for 2-3 subject line options with open-rate considerations. Preview text, a greeting, body sections with clear hierarchy, call-to-action button text and a sign-off follow, plus a reminder about the unsubscribe note.

**If the message belongs in a feed, ask for a social media post and name the platform.** The choices are LinkedIn, Twitter/X, Instagram and Facebook. Any post should fit its platform's format and length, hook the reader in line one, suggest 3-5 relevant hashtags, include a call to action or engagement prompt, and use emoji as the brand and platform warrant. LinkedIn posts get professional framing with paragraph breaks. Twitter/X posts are concise, punchy and inside the character limit. Instagram posts are visual-first and story-driven, with a hashtag block.